**Q: A Claude Code mod I use has an `Image` that doesn't draw when I'm in tmux. I already turned on passthrough for notifications. Shouldn't that be enough?**

Passthrough is only one of the two tmux lines involved. A mod's `Image` needs both of these in `~/.tmux.conf`:

```bash
set -g allow-passthrough on
set -g focus-events on
```

Apply them with `tmux source-file ~/.tmux.conf`, then detach from tmux, attach again, and restart Claude Code. That sequence is longer than the one for notifications, which asks only for a restart of Claude Code. The two lines may not be sufficient alone, because drawing inside tmux has further requirements that must be met too. Check your tmux version as well, since releases older than 3.3 have no `allow-passthrough` option.